**My app needs its dependencies installed and a database initialized before anything works. How would a Claude Code cloud session know to do that?**

It relies on setup commands that you define in your repository's configuration. A cloud session runs Claude Code on an isolated virtual machine holding a clone of your GitHub repository, and Claude prepares that environment by running whichever setup commands you have defined. Those commands can install dependencies, set up databases, or perform other initialization steps your project requires. This preparation comes first, and Claude starts on the task itself once the environment is ready. For your app, put the dependency install and the database setup among those commands.